**Q: Garbage input to `partialParse` in the Anthropic TypeScript SDK. What happens?**

It ends in an exception from `JSON.parse`. In the partial JSON parser vendored at `src/_vendor/partial-json-parser` in `@anthropic-ai/sdk`, the functions `tokenize` and `unstrip` return `null` when the text is not truncated JSON. That covers an unknown word or character outside a string (a backslash included) and a closing bracket that does not match the innermost open one. After that `null`, `partialParse` hands the original text, unrepaired, to `JSON.parse`, and `JSON.parse` throws. This path through `tokenize`, `unstrip` and `partialParse` is a local change to the SDK's `parser.ts`.